`reg-gap-analysis`, the gap analysis skill in the `ai-governance-legal` plugin of Anthropic's claude-for-legal repository, compares a new regulation or guidance with current policy and practice. It is manual: the user points it at a regulation or guidance document, using the form `/ai-governance-legal:reg-gap-analysis [regulation]`. For automated monitoring, the plugin's README says to pair it with the `regulatory-legal` plugin, if that plugin is installed.